**What comes back after a Skill is created**

After a successful `POST /v1/skills` call on the Claude API, the response tells the caller the new Skill's identifier (`id`), its label (`display_name`), its newest version (`latest_version_id`) and its origin (`source`). It also gives two ISO 8601 timestamps, `created_at` and `updated_at`, in a form such as `2024-10-30T23:58:27.427722Z`, and a `type` whose value is `"skill"` in every case. The beta Create Skill endpoint calls this return value a `BetaSkill` object.